`Marshal::Copy` moves bytes from a native buffer into a managed array in the C++/CLI samples of the Zoom plugin's Windows Video SDK guide. The destination is allocated with `gcnew array<Byte>(length)`, and the call is `Marshal::Copy(IntPtr(buffer), result, 0, length)`. A null buffer, or a length of zero or less, makes the method return `nullptr` first. The guide comments that the SDK may require the native buffer to be freed after the copy.

```cpp
if (!buffer || length <= 0) return nullptr;

array<Byte>^ result = gcnew array<Byte>(length);
Marshal::Copy(IntPtr(buffer), result, 0, length);

m_pNative->freeBuffer(buffer);  // SDK may require this
return result;
```